A compliance analyst at a retailer has two assignments: explain a rule under Canadian law, and compare how six U.S. states treat the same employment issue. She asks Claude to run both through the CoCounsel Legal plugin. The plugin's `cocounsel-legal:deep-research` skill, which runs Westlaw Deep Research, fits neither, and it names an alternative for each.

Foreign or non-U.S. law is excluded. For it, the skill suggests a country-specific version of Westlaw, such as Westlaw UK or Westlaw Canada, or Westlaw International. Her Canadian question would go there. The six-state comparison exceeds the limit of three jurisdictions that a research run accepts, and for comparisons across more than three the skill suggests AI Jurisdictional Surveys on Westlaw.